A customer support lead named Omar keeps the team's onboarding guide as an attachment. Feedback arrives in scattered messages, three versions circulate, and nobody is sure which is the latest. His company uses Claude on a Team plan.

Omar should start the guide from the Docs template for Claude artifacts. Templates are the starting points offered when a user creates an artifact, and Docs starts a doc that the team reads, comments on, and edits in place while Claude keeps it current. His colleagues can then leave their comments and corrections on that one doc.

Docs is on by default on Team plans. On Enterprise plans, it turns on by default on October 15, 2026. If it has been switched off, an Owner or Primary Owner can enable it under Templates in Organization settings > Artifacts.